A landscaping contractor cancels its subscription to a quote-writing app, and the app's developer considers handing the departed client's already-approved record to the next signup. On Claude Platform that isn't allowed. A zero data retention (ZDR) mark, stored in `policy_attestations` on a user profile, covers only the end customer whose eligibility was checked, so the profile is never reused for anyone else. The new contractor needs its own check and, if eligible, its own marked profile.

Once a customer is marked, the app sends that profile's ID on each request made for that customer. To see later whether a profile carries the mark, retrieve the user profile with `platform-efs-attestation-2026-11-05` in the `anthropic-beta` header, the same beta that was used to set it.